Two outputs from a museum's content tool look like siblings: a slide deck for a board meeting and a web page for a new exhibit. Nobody gave any styling instructions, and the developer searches the codebase for a shared template that isn't there.

The resemblance comes from Claude Opus 4.8, which has strong design instincts and a consistent default house style that appears in slide decks as well as web UIs. Its marks are:

- backgrounds in warm cream or off-white, around `#F4F1EA`
- serif display type such as Georgia, Fraunces or Playfair
- individual words accented in italics
- an accent color in terracotta or amber

If the museum likes the look, nothing has to change. If it wants another, two approaches work reliably with Claude Opus 4.8: specifying a concrete alternative, or having the model propose options before it builds.